**What do I need before my first call to Claude in Amazon Bedrock?**

*A teammate told me I have to install the AWS CLI before anything works. What's really required?*

The AWS CLI isn't mandatory. For Claude in Amazon Bedrock, which offers the Messages API on the `bedrock-mantle` endpoint, the required piece is an AWS account in which Amazon Bedrock model access is enabled for each Claude model you plan to call. You'll find the model access page in the AWS console at `https://console.aws.amazon.com/bedrock/home#/modelaccess`.

Installing and configuring the AWS CLI is an optional step, and its purpose in this setup is credential management. Add it if you want to manage credentials that way, and skip it otherwise.